"Our key can do everything else, so why not this?" asks a backend developer at a dental-appointment booking service. Her shell script sends an Admin API key in the `x-api-key` header, and she has pointed it at the endpoints that manage identities for keyless workloads.

Those endpoints belong to Workload Identity Federation (WIF) in the Claude Admin API, and they cover service accounts, federation issuers and federation rules. None of them accepts an Admin API key, so `x-api-key` examples from other parts of the Admin API don't carry over. Each request needs the API version header and an OAuth access token with the `org:admin` scope, sent as `authorization: Bearer`.

From a terminal, a user with the admin role obtains that token with the `ant` CLI:

```bash
unset ANTHROPIC_API_KEY
ant auth login --profile admin --admin
export ANTHROPIC_AUTH_TOKEN=$(ant auth print-credentials \
  --profile admin --access-token)
```

The token is short-lived and reaches the whole organization. The sign-in also makes `admin` the active profile for her other shells until she switches back.